**How do I make sure people sign in to Claude Code only with our company's organization?**

Use two keys in managed settings, the configuration that administrators deploy as `managed-settings.json`, through MDM, or through server-managed settings. `forceLoginMethod` pins how users log in, and `forceLoginOrgUUID` pins which organization they log in to:

```json
{
  "forceLoginMethod": "claudeai",
  "forceLoginOrgUUID": [
    "xxxxxxxx-xxxx-xxxx-xxxx-xxxxxxxxxxxx"
  ]
}
```

Together, these values permit claude.ai logins only, and only within the organization whose UUID is listed. Replace the placeholder with your real organization UUID before deploying. The deployed settings apply to each machine or account that receives them.